Reusing a Terraform directory from an earlier setup can cut Anthropic off from an Enterprise Frontier Safeguards (EFS) bucket for Claude. The current Amazon S3 setup file must stay out of any directory in which an older file was applied. Check the role names in your Terraform outputs: current names include a 20-character digest, and roles whose names lack it would be deleted by the apply, ending Anthropic's access to that bucket. The right response is to change nothing about those roles and contact Anthropic. A name such as `anthropic-efs-ingest` is the sign to look for.